An operations manager at a medical-device firm, Noor, is setting up Claude for the inventors on her team. Before connecting the firm's Lightbringer account, she asks what the plugin will be able to reach, and whether permission to read records also means permission to change them.

The Lightbringer plugin's listing in the Claude marketplace answers both. Access is scoped to the user's authenticated Lightbringer organisation, and the connection is made via OAuth, a standard for granting one application access to another. Read consent and write consent are separate, so agreeing to let Claude read the portfolio is a distinct step from agreeing to let it write. Lightbringer itself brings patent and invention management into Claude, and each person on Noor's team works within the organisation they authenticated to.